Lucía, a recruiter, wants Claude in her hiring channel on Slack to learn a process the team follows. She has no admin role and is drafting a ticket to IT, assuming she must wait in the queue.

The ticket may be unnecessary. In Claude Tag, plugins are bundles of one or more skills, and skills are instructions that teach Claude how to use a tool or follow a process. An Owner or a Claude Tag admin configures plugins and skills, but channel members can also add plugins to their own channel. Lucía does that from the channel's Configure page.

One exception applies: an admin can restrict editing. If that restriction is in place, members can't add plugins, and Lucía needs an Owner or Claude Tag admin to set it up.